Jeff Rubin, Syracuse University's Senior Vice President and Chief Digital Officer, told Anthropic about one of the biggest detractors of the university's AI rollout. She had been genuinely worried that it would ruin education, yet she had recently sent a note saying she was excited about the future. Rubin's explanation was that she had been heard, and that she had realized the effort was as much about educating her as about educating the students.